**Fields of `org_domain_sso_routing_updated`**

`org_domain_sso_routing_updated`, an activity in the Claude Compliance API feed (`GET /v1/compliance/activities`), has three fields specific to single sign-on routing. `domain` is a string naming the verified domain whose routing changed. `idp_connection_ids` lists the identity provider connections the domain routes to afterward, and `previous_idp_connection_ids` lists those it routed to before. Both arrays are optional, keep the order in which connections were added to the domain, and are empty when there are none. This excerpt shows a domain gaining a connection:

```json
{
  "domain": "example.com",
  "previous_idp_connection_ids": [],
  "idp_connection_ids": ["idpc_01Ab..."]
}
```